**Our team has only evaluated `claude-opus-4-8` as a backup. Can a C# request pin that model for when `claude-opus-5-6` declines, instead of taking the recommended one?**

Yes, with the array form of server-side refusal fallbacks, which names the fallback model explicitly. Put it on the beta messages call (`client.Beta.Messages`) in the Anthropic C# SDK:

```csharp
Model = "claude-opus-5-6",
Fallbacks = new([new("claude-opus-4-8")]),
Betas = ["server-side-fallback-2026-07-01"],
```

The beta is the same one that the `"default"` form (`new Default()`) takes. Keep the outer `new(...)`, since a bare `[...]` does not compile on the request.

The feature is documented only for the Claude API and Claude Models on Google Cloud (Anthropic managed). Sonnet requests have narrower lists: `claude-sonnet-5-5` may name only `claude-sonnet-5`, and `claude-sonnet-5-6` may name only `claude-sonnet-5-5` and `claude-sonnet-5`.